One write followed by one read is enough to come out ahead on Claude's 5-minute prompt cache entries. At a read price near 0.1× base input, the pair totals 1.35×, compared with 2× for sending the prefix twice uncached. An entry with a 1-hour lifetime spends 2× on the write alone, so it takes two reads, three requests in all, to reach 2.2× against 3×. Models with cheaper reads shift these results proportionally, since read pricing varies by model. The request count at which caching repays its write cost is the break-even point.